The highest cache hit on a Claude API request sets where prompt cache write billing begins. Only the delta beyond that point is billed as a write. In a steady multi-turn loop this gives a simple expectation for each request: everything accumulated so far is read from cache, and the write covers just what the last turn added. The response's `usage` object shows the split, with reads in `cache_read_input_tokens` and writes in `cache_creation_input_tokens`.